What does it cost to reach a particular service level, and where across an entire supply chain network should safety stock (buffer inventory) be placed? Both questions are addressed by one capability described in the Claude Marketplace. The listing that claims it belongs to Optilogic, a supply chain design and decision intelligence platform that connects to Claude.